`type` and `fieldType` are two separate keys in the definition of a HubSpot CRM property, and each accepts a fixed set of values. According to the HubSpot plugin's API reference in `anthropics/claude-tag-plugins`, `type` has seven possible values and `fieldType` has twelve. Both keys appear in the body of `POST /crm/v3/properties/{type}`, the call that creates a custom property.

```
type:      string, number, date, datetime, enumeration, bool, phone_number

fieldType: text, textarea, number, date, select, radio, checkbox,
           booleancheckbox, file, html, phonenumber, calculation_equation
```